A career coaching startup's front-end engineer needs one React click handler that gets credentials, opens the embedded Zoom call, and records success or failure.

The Component View skill of the partner-built Zoom plugin in anthropics/knowledge-work-plugins shows a `useCallback` join function for the Zoom Meeting SDK Web. It returns early if either ref is empty: `clientRef` holds the `ZoomMtgEmbedded` client and `containerRef` holds the container div. It then fetches `signature` and `sdkKey` from the backend, awaits `init()`, and awaits `join()`.

```tsx
const joinMeeting = useCallback(async () => {
  if (!clientRef.current || !containerRef.current) return;

  try {
    const { signature, sdkKey } = await fetchSignature(meetingNumber);

    await clientRef.current.init({
      zoomAppRoot: containerRef.current,
      language: 'en-US',
      patchJsMedia: true,
      leaveOnPageUnload: true,
    });

    await clientRef.current.join({
      signature,
      sdkKey,
      meetingNumber,
      password,
      userName,
    });

    setIsJoined(true);
  } catch (err) {
    setError(err instanceof Error ? err.message : 'Failed to join');
  }
}, [meetingNumber, password, userName]);
```

Success sets the `isJoined` state, and caught errors go into the error state.